# Where to look in `anthropic_beta_agents`: a lookup guide for tool settings

The Anthropic Terraform provider (public beta) offers the `anthropic_beta_agents` data source, whose read-only `items` list describes agents and their `tools`. The questions below point to the attribute that answers each one.

**Which MCP server does a toolset belong to?** Read `items.tools.mcp_toolset.mcp_server_name`, a String. It is one of three read-only attributes on `mcp_toolset`; the other two are `configs` and `default_config`.

**What defaults cover all tools from that server?** Read `items.tools.mcp_toolset.default_config`, the resolved default configuration for all tools from an MCP server.

**What is set for a named entry in an MCP toolset?** Look in `items.tools.mcp_toolset.configs`, an attributes list. Each entry has a String `name`, a Boolean `enabled` and a `permission_policy`, which is the permission policy for tool execution. All three are read-only.

**What are the defaults for `agent_toolset_20260401`?** That toolset has a `default_config` of its own, separate from the MCP one, at `items.tools.agent_toolset_20260401.default_config`. Its two read-only attributes are `enabled` (Boolean) and `permission_policy`.

**What input does a custom tool take?** Read `items.tools.custom.input_schema`. It contains the JSON Schema for the custom tool's input parameters, and the data source returns it as a String rather than as nested attributes.